**A "clear at least" amount in input tokens**

Zero is the lowest number that the Claude beta Messages API allows for a "clear at least" amount expressed in input tokens. The number goes in a numeric field named `value`, and a second field, `type`, is set to the string `"input_tokens"`. The object formed by this pair of fields is `BetaInputTokensClearAtLeast`, shown here at its minimum:

```json
{ "type": "input_tokens", "value": 0 }
```